**Q: Which includes does `VideoCanvasManager.h` need in the Zoom plugin's Windows sample?**

`VideoCanvasManager.h` is the header of the class that the Zoom plugin for Claude (Anthropic's knowledge-work-plugins repository) uses in its Windows example of rendering video with the Zoom Video SDK Canvas API. It includes `windows.h` and the SDK header `"zoom_video_sdk_interface.h"`, and it uses the `USING_ZOOM_VIDEO_SDK_NAMESPACE` macro before the class declaration. The top of the file reads:

```cpp
#pragma once
#include <windows.h>
#include <map>
#include <vector>
#include "zoom_video_sdk_interface.h"

USING_ZOOM_VIDEO_SDK_NAMESPACE
```

The standard `<map>` and `<vector>` headers appear as well. The class declared below these lines uses `HWND` window handles, SDK types such as `IZoomVideoSDK` and `IZoomVideoSDKCanvas`, and `std::map` members that track remote users.